A freelance copywriter is drafting next year's business budget. She prefers paying for software once a year, and she saw one price on her laptop and wonders whether her phone will show the same.

The Claude Max plan costs $100 per month, and that figure applies to web subscriptions only. Pricing in a mobile app may vary depending on the app platform, so she should not assume her phone matches the web price. Max is currently available only as a monthly subscription, which means she cannot pay for a year in advance and should budget it as a recurring monthly expense. She should also leave some room in her forecast, because Anthropic can change prices and plans at its discretion.